An IT support technician is helping three colleagues, one each on macOS, Linux and Windows, hook a locally built tool server into their desktop assistant. One of them reports that the settings file everyone mentions is nowhere on the machine. Claude for Desktop keeps its Model Context Protocol (MCP) server configuration in `claude_desktop_config.json`, and the location depends on the operating system:

- macOS: `~/Library/Application Support/Claude/claude_desktop_config.json`
- Linux: `~/.config/Claude/claude_desktop_config.json`
- Windows: `$env:AppData\Claude\claude_desktop_config.json`

A missing file has to be created by the user at that path. Any text editor works. With VS Code installed, the macOS colleague opens it this way, with a backslash before the space:

```bash
code ~/Library/Application\ Support/Claude/claude_desktop_config.json
```

The servers then go under the `mcpServers` key in that file.